A task that the user has scheduled is one example of work that Anthropic's proactive agent may carry out without asking first. For important actions such as making a purchase or sending an email, the agent is designed to check with the user beforehand, though not in every case. Anthropic stated both points about Claude Duet in its December 10, 2026 announcement that the product had left research preview.